Months ago, a film post-production house was approved by Anthropic after applying through the vendor of its Claude-based script breakdown tool. A new developer opens the application page and finds **Not eligible yet**. He assumes the wrong organization is on screen, since the company was never refused.

That status on an Enterprise Frontier Safeguards (EFS, in beta) application page in Anthropic's Verification Portal has two meanings: Anthropic didn't approve the application, or the approval ended. An earlier approval is therefore consistent with it. What to do depends on the rest of the page. If it says when the company can apply again, the developer waits until then and clicks **Apply again**. If it gives no such time, he clicks **Contact support**. A similar message shown straight after submitting means something else, namely that the portal didn't send the application.